A property manager's developer, Arjun, wants an AI application to do three different things with the company's system: file a repair order, read a building's tenant handbook, and follow a standard template for move-out conversations. He is unsure how to package them.

Server features in the data layer of the Model Context Protocol (MCP) map onto these needs. The data layer is MCP's JSON-RPC 2.0 based message protocol, and its server features let an MCP server, a program that provides context, offer three kinds of core functionality: tools for AI actions, resources for context data, and prompts for interaction templates. Arjun should expose filing a repair order as a tool, the handbook as a resource, and the move-out template as a prompt, all from his MCP server.